A graduate student on Claude's Free plan needs slides for a seminar, a written summary and, ideally, a short animation. Before starting, she wants to know which of these she can make without paying.

Three of the Claude Artifacts tools, which make content through a conversation with Claude, are included in every plan, the Free plan among them: Claude Design, Claude Slides and Claude Docs. Her slides and summary are covered.

The other two tools are narrower. Claude Dashboards is in beta on paid plans, so a Free account does not have it. Claude Motion is in beta only on Team and Enterprise plans, which leaves it out of reach on Free and also on individual Pro or Max plans. Anthropic points to its pricing page for details.